**The migration window in a Claude Enterprise domain claim**

The migration window is a 30-day period given to members who already hold a personal Claude account on a company's email domain when the company's Claude Enterprise organization claims that domain. A domain claim routes everyone signing in with the domain's addresses into the organization. The 30 days start when the admin initiates the claim, and members use them to decide how to move into a new organization account.